On a film shoot, the scheduling agent and a production coordinator both edit the same saved note about tomorrow's call times. The coordinator's dashboard loads the text, she adjusts one line, and saving wipes out a location change that the agent wrote in between.

The update call of Claude Managed Agents memory stores (beta) guards against this with optimistic concurrency: the edit carries a hash of the content that the caller read, and it's applied only if the stored content hash still matches. The hash goes in the `precondition` parameter. In Python, with `mem` as the memory the dashboard loaded:

```python
client.beta.memory_stores.memories.update(
    memory_id=mem.id,
    memory_store_id=store.id,
    content="Crew call 06:30, cast call 07:15.",
    precondition={"type": "content_sha256", "content_sha256": mem.content_sha256},
)
```

If the agent changed the note in the meantime, the hashes differ and its write isn't overwritten. The dashboard then re-reads the memory and retries.